`rbac_role_updated` is a Claude Compliance API activity type, listed by `GET /v1/compliance/activities`, that records an admin updating an RBAC (role-based access control) custom role. Its `role_id` field is a string holding the tagged ID of the role that was updated. The activity also includes an `actor` object.

```
GET /v1/compliance/activities?activity_types[]=rbac_role_updated
```